**The freee plugin for Claude**

The freee plugin connects the products of freee to Claude. It is listed in the Claude marketplace at claude.com/marketplace/plugins/freee-connector, where its English tagline reads "Draft, register, and analyze data across freee products." Users work with it through natural conversation, describing the task that they want done.

The three verbs of the tagline correspond to the three abilities that the listing spells out. For drafting, users can prepare journal entries. For registering, they can automate data registration. For analyzing, the listing says that they can get instant analysis of their business data. It presents the overall aim as turning everyday back-office tasks into conversations.

The listing is written in both English and Japanese. Its English text describes freee's product suite as five products: Accounting, HR, Invoicing, Sales and Project Management. The Japanese text gives seven names among the various products that can be connected to Claude: freee会計, 人事労務, 請求書, 工数管理, 販売, IT管理 and サイン.

The Japanese text also describes the plugin from the user's side. According to it, a person only has to talk to Claude for the freee operation they wanted to be completed. The same person can see data in whatever form they prefer and can receive advice.